**Where `/recap` works in Claude Code**

`/recap` gives you a summary when you open the session yourself and run it there: in the session's terminal, in the Desktop app, in the mobile app, at claude.ai/code, or over Remote Control. It also counts as your own input when you pass it to `claude -p`, or when your own Agent SDK application sends it to a session that the application launched. If a cloud scheduled task or another program sent the command, remove `/recap` from that prompt, since Claude Code answers those senders with a notice.